**Corrections to a draft onboarding guide on the Message Batches API**

A draft guide for new engineers described the Message Batches API, Claude Platform's way of processing many Messages API requests asynchronously. Four of its sentences were wrong. Each appears below with its replacement.

*Draft: "Batching is limited to a handful of smaller models."*
Replace with: Any Claude model can be used in a batch. Limits attach to particular options. For example, extended output, a beta enabled by the `output-300k-2026-03-24` header, raises the `max_tokens` cap from 128,000 to 300,000, but on Claude Opus 5.6 and Claude Sonnet 5.6 a request above 128,000 output tokens fails even with the header. Both models still accept ordinary batch requests.

*Draft: "Batches exist only on the Claude API."*
Replace with: Claude Platform on AWS and Claude Models on Google Cloud (Anthropic managed) offer batch processing alongside the Claude API. All three support it for Messages API requests with all models.

*Draft: "Prompt caching is pointless in a batch."*
Replace with: Prompt caching works in batches. When many requests start with the same text, such as one long style guide, that shared prompt prefix can be cached to bring down cost and latency. Hits are best-effort, because the requests can be processed concurrently and in any order.

*Draft: "The batch endpoint is eligible for zero data retention and HIPAA."*
Replace with: `/v1/messages/batches` is not eligible for zero data retention (ZDR), and it is not eligible for HIPAA either.